The cold-start-interview skill, part of the legal-clinic plugin in Anthropic's claude-for-legal GitHub repository, is the one-time setup that a supervising professor runs for a law school clinic. Once Claude has written the practice profile, the clinic's configuration file, the skill has it ask "Want to see what I can help with?" and, on a yes, show a specific list of the tasks the plugin handles best. Claude skips the offer when the supervisor has already named a concrete first task during the interview. The skill describes the offer as answering both the cold-start problem and the value-prop problem.